**Code review: removing old AGENTS.md workarounds for Claude Code**

This pull request cleans up four repositories that predate direct `AGENTS.md` support, which arrived in Claude Code v2.1.277. By default, Claude reads `AGENTS.md` on its own when no `CLAUDE.md` file is in the working directory or above it.

**`billing/CLAUDE.md`, unchanged in this PR:**

```markdown
Please read AGENTS.md before you start.
```

Change requested. With this sentence, Claude sees `AGENTS.md` only if it decides to open the file. Either delete this `CLAUDE.md` so that `AGENTS.md` is read directly, or replace the sentence with an `@AGENTS.md` import.

**`search/CLAUDE.md`, deleted in this PR:**

```markdown
@AGENTS.md
```

One question before approving. An import like this may stay, and removing the file is reasonable since it holds nothing else. Keep it, though, if some sessions can't load `AGENTS.md` directly. Those include versions before v2.1.277, setups where someone disabled the built-in `AGENTS.md` plugin with `/plugin`, and in some cases the first session after an upgrade from v2.1.276 or earlier. Such sessions read `CLAUDE.md` files only and don't show **Project instructions** in `/config`, so the import is what delivers `AGENTS.md` to them.

**`docs-site/CLAUDE.md`, a symlink, deleted in this PR:**

```bash
ln -s AGENTS.md CLAUDE.md
```

Approved. Keeping the link would also have been fine, because Claude reads the content once in both cases.

**`mobile`: the `SessionStart` hook that prints `AGENTS.md` is still configured.**

Change requested. Claude now loads that file directly in this repository, so the hook puts a second copy into the context. Please remove it.